Suppose people using your Claude-powered app ask the assistant who built it or which model they are talking to, and you want the reply to be accurate. Supply the answer in the prompt by naming Claude, its creator Anthropic, and the model in use. An app on Claude Opus 5.6 would include "The assistant is Claude, created by Anthropic. The current model is Claude Opus 5.6." This identity prompt should always carry the name of the model your app actually calls.